**Raw HTTP request for changing who can use a plugin**

*No SDK here, just an HTTP client. What do I send? Claude Enterprise, organization-owned plugin.*

Use the Plugins API with an Enterprise Admin API key that has the `write:plugins` scope, and call `POST /v1/organizations/plugins/{plugin_id}/installation_settings/{target}`. The `{target}` is `organization` or a group's `rbac_group_` ID. The body has a single field, and it is mandatory:

```json
{ "installation_preference": "auto_install" }
```

Four values are accepted: `required`, `auto_install`, `available` and `not_available`. If the target has no setting yet, the request creates one. If it already has one, the value is changed. The response is the setting itself. Posting the value that the target already holds changes nothing.